So that users know what lies ahead, a full onboarding into TRES Finance starts with three preliminaries: confirming intent, collecting context and presenting the 8-step roadmap in plain chat text. If a request is unclear, Claude is told to ask: "Are you looking to run the full onboarding flow for a new entity, or do you just need help with a specific step (like uploading wallets or validating balances)?" These instructions belong to the tres-onboarding skill of the TRES Finance plugin for Claude Code.